**A plugin is absent and the Plugins page reports files that couldn't load**

When a plugin listed in an organization's `marketplace.json` doesn't appear in Claude Desktop on 3P, and the **Plugins** page displays "Some plugin files couldn’t load", possibly alongside "1 configured marketplace couldn’t load", look at how the plugin's folder is stored in the marketplace repository. One cause is that the folder is a git submodule. The remedy has two parts: put the plugin's files into the repository in place of the submodule, then change `ref` on the entry if it is pinned to a commit.